**Our open matters are scattered across engagement letters, email threads and a couple of spreadsheets, and separately I'm supposed to watch for new regulations. Does Claude for Legal have tools for either job?**

Anthropic's Claude for Legal gallery has an artifact, meaning an interactive tool used in Claude, for each. Matter board turns engagement letters, emails, or spreadsheets into one board of open matters, and it shows the owner, the next step, and the next deadline.

For the regulatory side, Regulatory horizon scan maps upcoming regulations on a timeline. It bases that map on your company's business and where it operates, and it ranks the regulations by impact with links to the sources.